**My egress filter only understands IPs, but my task list is hostnames. How do I bridge that?**

*The agent needs two sites, `example.com` and `iana.org`, and nothing else.*

Resolve the hostnames you allow when the container starts, and use the resulting addresses in your rules. That is the approach whenever egress rules match IP addresses for a browser driven through the beta browser toolset in Claude's Python or TypeScript SDK.

Keep the list as short as the job: outbound connections should go only to the hosts the task needs. In your case, the container looks up those two names at startup, permits connections to their addresses, and denies other destinations. DNS stays allowed only to the container's resolver.